**The JSON response inside a Java conversion error**

A conversion error is what the Claude Java SDK reports when a structured outputs JSON response can't be turned into an instance of the target Java class. Its message embeds the JSON response, which helps with diagnosis. The same feature is a risk when the response might contain sensitive information. In that case, either avoid logging it directly or make sure any sensitive details are redacted from the error message.